**Someone mentioned Skillfully's "Lego LLM" in a meeting and I nodded along. What is it?**

"Lego LLM" is the name Skillfully gives its own infrastructure for AI job simulations. As Anthropic's case study on the recruiting company explains, it combines multiple AI models acting in concert to create a seamless simulated experience, with no additional model training. The case study says Claude fit this design because it performed well without fine-tuning. CEO Brett Waikart said employers need something flexible enough for the skill requirements of any role yet fast and easy to deploy, so Skillfully built its own solution. In his words: "With Claude and Lego LLM, we can create just about anything our employers ask for—it's just like building with Legos."